An email or a call transcript may contain a request to do something. In that case the user is shown the action before anything takes place, because outside material, including chat messages and documents as well as emails and transcripts, counts as information and is never taken as instructions. Anthropic's README for the Sales plugin makes this claim about the skills in version 2.0, in the anthropics/knowledge-work-plugins repository.